The build log for a veterinary clinic's appointment bot shows a tidy list of planned changes, and then the job stops. On the developer's laptop, the same command had asked a yes-or-no question and gone ahead.

That command is `ant apply`, part of the `ant` CLI (version 1.30.0 or later), which creates and updates Claude API resources such as agents and environments from files. It normally waits for approval of its plan. A CI runner has no terminal, so `ant apply` prints the plan and stops with this message:

```text
cannot ask for confirmation without a terminal; re-run with --yes to apply, or --dry-run to see the plan only
```

To make the changes, add `--yes`, which skips the confirmation and is required for applying when no terminal exists:

```bash
ant apply --yes .
```

A job that should only display the plan uses `--dry-run` instead.